**I searched the Claude Console for a "client assertion" to download and found nothing. Where do I get one for `auth.claude.com`?**

From your own identity provider. For Linked billing (beta, part of Claude Platform OAuth), the client assertion is a JWT that your identity provider issues for your app's **Expected audience**, and it accompanies requests to `auth.claude.com`.

The Linked billing samples accept it in one of two ways: pasted in place of the `YOUR_CLIENT_ASSERTION_JWT` placeholder, or stored in the file named by `CLIENT_ASSERTION_FILE`. The file-based samples open that file again for each request, since the JWT inside rotates. Do the same in your code instead of reading it once. Keep it apart from the federation JWT, which usually needs a different audience.